**Q: I've done SEO for years and want specifics. What does the Abency plugin give Claude for working with keywords?**

Abency, a marketing agency plugin in the Claude marketplace, says in its listing that you can do keyword research and SEO tracking ("seguimiento SEO") from Claude in natural language. Four entries in its tool list start with the `keywords_` prefix: `keywords_analyze_competitor`, `keywords_difficulty`, `keywords_for_site` and `keywords_generate_clusters`. Going by those names, they concern competitor analysis, keyword difficulty, keywords for a site and keyword clusters. Keyword research runs over the same single connection that Abency uses for all of the agency's brands.